**Java dev here. I never enabled thinking on Claude Haiku 5.5, so can anything besides the reply text eat into `maxTokens`?**

Yes, thinking can. Claude Haiku 5.5 has thinking on by default, and those tokens count toward the output limit, so leave room for them. The limit is `maxTokens` in the Java and PHP SDKs, `MaxTokens` in C# and Go, and `max_tokens` elsewhere.

You have two ways to get less thinking. The first is to lower effort, the `output_config.effort` setting that mainly determines how much the model thinks. The second is to switch thinking off with `thinking: {"type": "disabled"}`.

Disabling works only when effort is `high` or below, meaning `low`, `medium` or `high`. At `xhigh` or `max`, Claude Haiku 5.5 answers that setting with a 400 error.